Gerund form, meaning a verb plus -ing, is a suggested naming pattern for Agent Skills. A name in this form states the activity or capability that the Skill gives Claude, so a reader knows its purpose at once. Good examples are `processing-pdfs`, `analyzing-spreadsheets`, `managing-databases`, `testing-code` and `writing-documentation`. The name goes in the `name` field of the YAML frontmatter in `SKILL.md`, and that field accepts only lowercase letters, numbers and hyphens.

```yaml
name: processing-pdfs
```